**Blocked shell commands** in Claude for Government gained an effect on Claude Desktop's Code tab in release 2026.10.21.1. While the setting lists any command at all, the Code tab asks the member before each command that Claude runs in its Terminal panel. The prompt appears even when the session is in bypass-permissions mode or Auto mode.